# Managed configuration keys added in Claude Desktop v1.37937.0

Administrators can configure Claude Desktop in two notations. MDM keys are the names deployed through a plist or the registry. The equivalent JSON shape is used in a local configuration file or in remote configuration served from a bootstrap URL. Release v1.37937.0 (2026-08-25) added eight keys, and some have a different name in each notation.

Three of the keys concern cost estimates. `inferenceModelPricingEnabled` is a boolean that shows estimated cost, `inferenceModelPricingMultiplier` is a number acting as a price multiplier, and `inferenceModelPricing` is an array of objects holding model pricing. In JSON, that release grouped them under `models.pricing` as `enabled`, `multiplier` and `models`. Each entry had a string `name` and four numeric rates.

Two booleans govern what users may add themselves: `userPluginMarketplacesEnabled` allows user-added plugin marketplaces, and `userPluginUploadsEnabled` allows user-added plugins. Both keep their names under `plugins`.

The integer `mcpToolTimeoutSec` sets the timeout for MCP tool calls and becomes `mcp.toolTimeoutSec` in JSON. The last two keys sit unchanged under `workspace`: the boolean `skipWebFetchPreflight` skips the WebFetch domain check, and the string `organizationInstructions` carries organization instructions.

The JSON shape in v1.37937.0, with type placeholders as values:

```json
{
  "models": {
    "pricing": {
      "enabled": "<boolean>",
      "multiplier": "<number>",
      "models": [
        {
          "name": "<string>",
          "inputPerMtok": "<number>",
          "outputPerMtok": "<number>",
          "cacheReadPerMtok": "<number>",
          "cacheWritePerMtok": "<number>"
        }
      ]
    }
  },
  "plugins": {
    "userPluginMarketplacesEnabled": "<boolean>",
    "userPluginUploadsEnabled": "<boolean>"
  },
  "mcp": {
    "toolTimeoutSec": "<integer>"
  },
  "workspace": {
    "skipWebFetchPreflight": "<boolean>",
    "organizationInstructions": "<string>"
  }
}
```